**Our UI shows a live status line built from the notes that Claude writes between tool calls. Anything to watch for before we adopt Claude Sonnet 5.6?**

Yes, some of those lines would be blank. The notes are progress updates, and the Claude API returns them as `thinking` blocks. Claude Sonnet 5.6 hides the longer ones by default: an update that runs past a sentence or two comes back as an empty `thinking` block.

To get that text for your status line, set the thinking display value to show the updates. Without that setting, expect empty blocks for longer updates. Plan for a second change as well: thinking is always on in Claude Sonnet 5.6, so start at `low` effort to limit the cost and latency that it can add.